Following a merger, a warehouse-robotics firmware team has engineers reaching Claude Code in two ways. Some use pay-as-you-go API keys from a Commercial organization, and others go through Claude Enterprise. The team lead wants one sentence saying which no-storage agreement applies to everyone.

It takes two sentences, because zero data retention (ZDR) for Claude Code comes through two separate offerings, chosen by how Claude Code is accessed. The API-key engineers are covered when their Commercial organization has a Legacy ZDR arrangement for the Claude API; without that arrangement, they are not. The Claude Enterprise engineers fall under a distinct offering, ZDR for Claude Code on Claude Enterprise, once Anthropic has enabled it for their organization.

ZDR prevents prompts and responses from being stored at rest after the response is returned, except where needed to comply with law or combat misuse. With metrics logging enabled in Claude Code, productivity data such as usage statistics is exempt.